A project's Files section in Claude holds uploads as persistent reference across conversations. It is one of two places where a file can go, the other being an individual chat. Uploading to a chat attaches the file to that conversation, while placing it in the Files section of a project keeps it on hand as reference beyond a single chat.